Dana manages a few hundred Macs and Windows laptops at a clinic network on Claude Enterprise. Her current method for setting up Claude Desktop is an emailed checklist that asks staff to sign in with their work account and leave add-ons alone, and few people follow it.

A Claude Desktop policy replaces the checklist. It is a set of settings that the organization's device management tool installs on each computer, as a configuration profile on macOS or as registry values on Windows. With one policy, Dana can restrict sign-in to her organization, turn off local MCP servers and desktop extensions, and keep session content out of Cowork monitoring events. For Cowork (local mode), meaning Cowork sessions that run locally in Claude Desktop, Anthropic recommends deploying the policy before the Primary Owner applies the HIPAA configuration.